**Q: I spotted cookies on Anthropic's sites with names about color schemes and sidebars. Are those optional extras I can decline?**

They can't be declined. Anthropic lists them with the purpose "Preferences" and puts them among its necessary cookies, the category that provides basic functionality and cannot be refused. There are four first-party cookies of this kind, meaning Anthropic sets them itself, and each one lasts 1 year.

`CH-prefers-color-scheme` has the widest reach, covering anthropic.com, claude.ai and console.anthropic.com. `lastActiveOrg` and `console-sidebar-expanded` both apply to anthropic.com and claude.ai. The fourth, `user-sidebar-visible-on-load`, is limited to claude.ai.